`get-developer-docs-reference` is one of the components included in ThoughtSpot Spottercode, a plugin listed in the Claude marketplace for ThoughtSpot developer documentation. Its role, in the words of the listing, is "Guidance for searching general ThoughtSpot developer documentation". It is the general-purpose entry of the three; the REST API v2 and the Visual Embed SDK each have a component of their own.